`anthropic-version` is a string header on the Claude Compliance API's List local sessions endpoint, `GET /v1/compliance/apps/sessions/local`, and it states the API version for the request. The example call to this endpoint gives it the value `2026-10-21`:

```bash
curl https://api.anthropic.com/v1/compliance/apps/sessions/local \
    -H 'anthropic-version: 2026-10-21' \
    -H "Authorization: Bearer $ANTHROPIC_COMPLIANCE_API_KEY"
```

It appears next to the `Authorization` header, which carries the compliance API key, and those two are the only headers that the example sets.